Reaching every Claude model that Microsoft Foundry carries requires the hosting option in which inference runs on Anthropic infrastructure, named Hosted on Anthropic. The alternative, which runs inference on Azure infrastructure and is named Hosted on Azure, includes only some models from the Opus, Sonnet, and Haiku families. Since a developer selects between the two during deployment configuration, that step is the moment to confirm that the wanted model is covered.